A plugin that inserts email templates, signatures or Zoom meeting links into a message can do that work in just one part of the Zoom client, the Mail tab. Elsewhere in the client, those mail capabilities do not function. This plugin context limitation comes from `zmail-sdk.md`, the Zoom Mail reference in the Zoom plugin of the anthropics/knowledge-work-plugins repository, and it applies to the mail features of the Zoom Apps SDK, the package installed with:

```bash
npm install @zoom/appssdk
```